Twelve tools appear on the Claude marketplace listing for a plugin that brings candidate sourcing into Claude. Three have `agent` in their names: `create_agent`, `get_agent_schema` and `manage_agent`. Four more start with `get_`: `get_candidate_details`, `get_data`, `get_project` and `get_schema`. The remaining five are `ping`, `resolve`, `search_shortlist`, `start_sourcing` and `whoami`. This set of 12 belongs to the Juicebox plugin, which connects Juicebox to Claude.